**Q: Could someone show a working settings example that registers one MCP gateway as an agent token recipient in self-hosted Claude Managed Agents?**

Add this section to the server's settings file:

```yaml
agent_identity:
  issuer: https://agents.example.com
  key_file: /run/cma-server/agent-identity/signing-key.pem
  direct:
    audiences:
      - audience: https://mcp-gateway.example.com
        urls:
          - https://mcp-gateway.example.com
```

`issuer` is the URL where you publish the public keys, and `key_file` locates the signing key. Each entry under `direct.audiences` describes a receiver, the MCP server or gateway that checks the tokens. Its `audience` is an `https://` URL naming that one receiver. Its `urls` are URL prefixes, and the MCP servers under them can receive a token for that audience. One edit sits outside this block: list the receiver's hostname, here `mcp-gateway.example.com`, in `mcp.allowed_hostnames`.